`anthropic_access` events, which Access Transparency writes when Anthropic personnel view covered content, are queried like any other activity on the Compliance API Activity Feed. Pagination is shared with the rest of the feed. So is date-range filtering, through `created_at.gte` and `created_at.lt`. Responses come in the same envelope too, with the fields `has_more`, `first_id`, and `last_id`.